**A status parser that breaks on new wording**

An interface on the Claude Messages API shows a "checking weather" label whenever Claude's comment begins with "I'll help you check". The label will be unreliable, because Claude explains its tool calls in various ways, and no phrasing or layout should be counted on. The sound approach is to treat the comment as regular assistant-generated text. If the developer wants the comments to read a certain way, their style and content can be guided through system prompts and through `<examples>` in the prompt.